**Where does the session memory cookbook put the cache marker? On every message?**

Only on one: the last user message. In the Claude Cookbook's "Session memory compaction" recipe (January 2026), the Python helper `add_cache_control(messages)` first locates the index of the final message whose role is `user`. It then rebuilds every message with its text in a content list and attaches the prompt caching marker to that last user message alone, matching the standard API call pattern:

```python
content_block: TextBlockParam = {"type": "text", "text": text}
if i == last_user_idx:
    content_block["cache_control"] = {"type": "ephemeral"}
cached_messages.append({"role": msg["role"], "content": [content_block]})
```

All other messages get the list wrapping without `cache_control`.